**Reading the batch ID from a deletion response**

To learn which Message Batch a Claude API delete call removed, look at the batch ID in the response. That ID is present under two keys with identical values, and only one of them is the right one to read. The shorter key, `id`, is deprecated. Code that still reads it loses no information by switching, because the value always matches. The field of the `DeletedMessageBatch` object to use is `message_batch_id`.